After sorting out the credentials Claude will use in his team's channels, an engineering director asks what else has to be decided before people start sending it work.

In Claude Tag, Anthropic's product for working with Claude in shared channels, admins define four things in addition to credentials:

- **Repository access** sets which repos Claude can read and write to.
- **Connectors** are the tools and API keys Claude uses to do its job.
- **Skills and plugins** are folders of instructions, scripts and resources that Claude loads dynamically to improve performance on specialized tasks.
- **Standing instructions** are custom instructions and context for each channel.

These settings sit with admins because Claude Tag uses agent identity, under which Claude works through its own workspace accounts. The director can take this list to his admin and go through it item by item.